**How large an image each Claude model accepts without resizing**

Up to 2576 px on the long edge and up to 4784 visual tokens: those are the image limits in the Claude API for Claude 4.7 and later models, and the set is called the high-resolution tier. Every other Claude model stops at 1568 px on the long edge and 1568 visual tokens, the limits of the standard tier. A visual token is the unit of image cost, derived from width and height in 28-pixel steps. Code that predicts resizing should pick the tier from the model it calls.